How much monitoring a trial receives, of what type and how often, turns on factors weighed in the risk assessment. Among them are quantity of data, stage of the study, relative safety of the study intervention, electronic data capture and geography. Others are study design complexity, endpoint types, the study population's clinical complexity, and the relative experience of the principal investigator and of the sponsor with that investigator. This list is given under Clinical Monitoring in the NIH/FDA protocol template that accompanies the clinical-trial-protocol skill in the anthropics/healthcare GitHub repository.